**There's a runaway workflow run on our self-hosted Claude Managed Agents server. How do I stop it, and can I pick it up again later?**

You can end it, but an ended run can't be resumed. Runs of dynamic workflows (beta) are managed with `cma-server sched -config /etc/cma-server/config.yaml`. Its `runs` argument lists open runs so you can find the IDs. Replace `runs` with `end-run <session-id> <run-id>` to end one run, or with `end-run <session-id> --all` to end all of a session's runs. On Kubernetes:

```bash
kubectl -n cma-server exec deployment/cma-server -- /usr/local/bin/cma-server sched -config /etc/cma-server/config.yaml end-run <session-id> <run-id>
```

Use the earlier object names if your server values file sets `earlierNames: true`.